One teammate on a live pair-programming product changed the agent's speed setting, and another now has to work out which token prices to put in the cost spreadsheet. The agent runs on Claude Managed Agents, so the field to check is the agent's `model.speed`. When `model.speed` is set to `"fast"`, fast mode premium pricing applies to the agent's sessions, and the standard per-model token rates no longer describe the cost.

The spreadsheet should therefore use fast mode premium prices for any agent whose `model.speed` is `"fast"`. Session runtime remains its own line item, at $0.08 USD per session-hour while the session is `running`. The exception is Amazon Bedrock, where AWS bills Claude Managed Agents sessions and Anthropic's session rates are not the ones charged.